# Decision guide: which `code-quality` file holds which kind of content

The plugin-structure skill of the plugin-dev plugin (repository anthropics/claude-plugins-official) uses an invented plugin, `code-quality`, as its standard example. Its coding rules, language guides and checks are kept in different files, and three questions locate them.

**Is it a core rule, or a short pattern that illustrates one?** Look in `skills/code-standards/SKILL.md`, the main file of the `code-standards` skill. The JavaScript error-handling pattern lives there. It awaits a call inside try/catch, and its catch block logs through `logger.error` with sanitized data, the message and the stack, then throws a specific error type that keeps the original as its cause:

```javascript
    logger.error('Data processing failed', {
      data: sanitize(data),
      error: error.message,
      stack: error.stack
    })
    throw new DataProcessingError('Failed to process data', { cause: error })
```

**Is it detailed guidance for one language?** Open `references/style-guide.md`, which `SKILL.md` points to for comprehensive style guides by language.

**Is it a check tied to an event?** It belongs in `hooks/hooks.json`, whose keys are hook event names; the example has `PreToolUse` and `Stop`. An event's value is an array of entries, each pairing a `matcher` with a `hooks` array. Every hook in that array declares a `type` and a `timeout`, along with either a `prompt` or a `command`. The `Stop` entry shows the shape:

```json
{
  "matcher": ".*",
  "hooks": [
    {
      "type": "command",
      "command": "bash ${CLAUDE_PLUGIN_ROOT}/hooks/scripts/validate-commit.sh",
      "timeout": 45
    }
  ]
}
```

The `PreToolUse` entry has the same structure, with `"type": "prompt"` and a `prompt` field where this one has `command`.